**Got error code -32022 from an MCP server. Meaning?**

The server doesn't implement the protocol version your request used. SEP-2575 ("Make MCP Stateless", created 2025-06-18) defines this Model Context Protocol error in TypeScript:

```ts
export const UNSUPPORTED_PROTOCOL_VERSION = -32022;

export interface UnsupportedProtocolVersionError extends Omit<
  JSONRPCErrorResponse,
  "error"
> {
  error: Error & {
    code: typeof UNSUPPORTED_PROTOCOL_VERSION;
    data: {
      supported: string[];
      requested: string;
    };
  };
}
```

In the `data` object, `supported` is the array of protocol version strings the server supports, and `requested` is the version your client asked for. Choose a version from `supported` that your client also supports, then retry. The SEP is a Final, historical record of the accepted design, so check the current MCP specification for authoritative requirements.